**Stated Capabilities of the Deel Plugin Compared with Its Tools**

Deel's listing in the Claude marketplace says that its plugin lets a user manage contracts, track payments, handle time-off, run payroll calculations and query HRIS (human resources information system) data, using natural language throughout. The table sets the first four of those capabilities beside tools that the plugin includes, grouped by the subject in each tool's name.

| Stated capability | Related tools |
|---|---|
| Manage contracts | `create_a_new_contract`, `create_contract_for_eor`, `amend_contract`, `get_contract_payment_dates` |
| Track payments | `add_off_cycle_payment_for_contract`, `create_invoice_adjustment`, `get_adjustments`, `get_advance_eligibility_check` |
| Handle time-off | `create_time_off_request`, `cancel_time_off_request` |
| Run payroll calculations | `calculate_employment_cost`, `calculate_employment_cost_for_multiple_countries`, `calculate_eor_versus_entity_hiring_costs`, `calculate_take_home_pay` |

The rows differ in the kind of action their names describe. Contract tools create, amend and retrieve, and one of the two creation tools is specific to an EOR, or employer of record. Payment and adjustment tools are split evenly: two add or create something (an off-cycle payment for a contract and an invoice adjustment) and two begin with `get` (adjustments and an advance eligibility check). The time-off pair consists of opposites, with one tool creating a request and the other cancelling one. All four calculation tools start with `calculate`, and they cover employment cost, employment cost for multiple countries, EOR versus entity hiring costs and take-home pay.

Contracts and payments overlap in two places. `get_contract_payment_dates` is a contract tool about payment timing, and `add_off_cycle_payment_for_contract` is a payment tool tied to a contract.